**There's a README in my `skills/` folder. Will a wildcard try to upload it as a skill?** *Also curious what happens while the folder is still empty.*

The README is ignored. In a file for `ant apply`, the `ant` CLI command that manages Claude API resources as code, a path can be a glob (a wildcard pattern). Under an agent's `skills`, the glob references each skill it matches and skips any other match:

```yaml
skills:
  - ../skills/* # every skill under skills/
```

An empty folder is a different matter. A path or glob that matches nothing is an error, so add the line to your agent's frontmatter once at least one skill directory, with its `SKILL.md` at the root, exists. A mistyped path that matches no file fails the same way.